**Q: If I leave `thinking` out of my request to Claude Sonnet 5.5, I get no thinking, right? I assumed it was opt-in.**

That assumption is wrong for Claude Sonnet 5.5 (model ID `claude-sonnet-5-5`). Extended thinking, where Claude reasons before giving its final answer, is adaptive on this model: the model itself decides how much to think for each request. Adaptive thinking is also the default, so a Claude API request that omits the `thinking` parameter still uses it.

To state it explicitly in the Anthropic Python SDK, pass this argument to `client.messages.create`:

```python
thinking={"type": "adaptive"}
```

Because Claude Sonnet 5.5 chooses the amount request by request, some prompts may get no thinking at all. You can steer how hard it thinks with `output_config={"effort": ...}`.